Before a contractor hands a tour-booking site back to its owner, he wants to clear out the Claude API keys he created during development. The names, such as "test2" and "temp-new", tell him nothing about which ones the live site depends on.

The API keys page of the Developer Console has the evidence. On December 4, 2024, Anthropic added two columns to that page, **Last used at** and **Cost**, along with the ability to sort by any column.

He sorts by **Last used at** to separate keys with recent traffic from those that have sat idle, then sorts by **Cost** to see which key carries the spending. A key that is both recently used and costly is probably the live site's, and the idle ones are his candidates for removal.